Amara's TypeScript chatbot is connected to a server that offers weather tools. Claude's response names a tool and supplies its inputs, and she has started writing a `switch` statement that maps each name to hand-written code.

She doesn't need it. In the TypeScript client from the Model Context Protocol (MCP) tutorial "Build an MCP client" (docs version 2026-07-28), every `tool_use` block in Claude's response is forwarded to the MCP server with `callTool`. The block's `name` identifies the tool and its `input` becomes the arguments:

```typescript
for (const toolUse of response.content) {
  if (toolUse.type !== "tool_use") continue;
  const toolArgs = toolUse.input as { [x: string]: unknown } | undefined;
  const result = await this.mcp.callTool({
    name: toolUse.name,
    arguments: toolArgs,
  });
}
```

`callTool` also validates the result against the tool's declared schema. A result that doesn't match makes it throw a `ProtocolError`, so the complete client wraps the call in `try`/`catch`.